"Flag each; do not opine." That instruction governs how Claude treats the ways an asserted utility patent might be invalid. The grounds to raise are § 101 eligibility under *Alice* / *Mayo*, § 102 anticipation, § 103 obviousness, and the § 112 requirements of written description, enablement and definiteness. Alongside them go any known prosecution history, known prior art, and known results of IPR (inter partes review) or PGR (post-grant review). The checklist belongs to the patent mode of infringement-triage in Anthropic's ip-legal plugin, published in claude-for-legal.